# Decision guide: retry, investigate, or contact Anthropic?

Claude reported a failed request on a Claude Tag federated connection (a gateway, AWS role, Google Cloud identity, or authorization server). The reason text tells you which response fits.

**Retry** when the status is HTTP 503 and the reason is "credential injection temporarily unavailable; retry the request" or "injection capacity exceeded; retry the request". Wait a minute, then ask Claude to try again. The cause was short-lived: a server error (5xx), a 429, or a timeout from Anthropic's identity service, your cloud provider's token exchange, or your authorization server; a backoff after a failure moments earlier; or your organization's limit on new identity tokens.

**Check your own service** when one connection keeps returning that 503. Confirm that the authorization server or cloud provider is reachable and healthy, and go to your Anthropic account team after that.

**Look at your gateway** when a gateway connection produces a 401 or 403. A gateway's refusal of the token passes straight through to Claude, so the status Claude reports is the one your gateway sent.

**Change the host or the connection** for HTTP 403 "request blocked: this Google credential only works for requests to Google API hosts". For a Google API, check which host Claude used. Any other target needs a different connection.

**Contact Anthropic** for HTTP 502 `injection failed` when all of these hold:

- You allowed time for log delivery, and your logs still show no attempt at the time of the request.
- The reason doesn't say that the sign-in was refused.
- Neither exception explains the gap: AWS credentials reused from an earlier sign-in, or a Google refusal that went unlogged.

Together those conditions mean that the identity token wasn't issued.